**Q: I assumed every finding from `ReportFindings` comes with a line number and a severity, but my TypeScript code is complaining that they might be undefined. Why?**

Those two fields are optional. In the TypeScript Agent SDK, each item in `ReportFindingsOutput.findings` guarantees only three strings: `file`, `summary` and `failure_scenario`. Everything else may be absent:

```typescript
findings: Array<{
  file: string;
  line?: number;
  summary: string;
  failure_scenario: string;
  short_summary?: string;
  category?: string;
  severity?: "important" | "pre_existing" | "nit";
  verdict?: "CONFIRMED" | "PLAUSIBLE";
  outcome?: "fixed" | "skipped" | "no_change_needed";
}>;
```

Watch the casing when you compare values. The `verdict` values are uppercase, while `severity` and `outcome` use lowercase words with underscores, such as `"pre_existing"` and `"no_change_needed"`. The `ReportFindings` tool itself needs Claude Code v2.1.196 or later.